# How to install the Claude for Healthcare plugin

Claude for Healthcare is a single plugin in Anthropic's GitHub repository `anthropics/healthcare`. It gathers skills, which are written procedures that Claude reads, for payer, provider, pharma, research and general engineering work.

**1. Check that your use fits the plugin's status.** The plugin is marked experimental. It is under active development and is provided as-is for evaluation against test or sandbox systems. It is not validated for clinical use and is not a medical device, and it should not drive patient-care or coverage decisions without qualified human review.

**2. Run the two install commands in order.** The first adds the marketplace, and the second installs the plugin from it.

```
/plugin marketplace add anthropics/healthcare
/plugin install healthcare@healthcare
```

One installation covers every audience. Skills load only when they are relevant, which keeps the bundle cheap, so you install once and use what applies to you.

**3. Know which servers come with it.** The file `.mcp.json` connects five hosted MCP (Model Context Protocol) servers that need no setup:

- CMS Coverage
- ICD-10 Codes
- NPI Registry
- Clinical Trials
- PubMed

A sixth server, `fhir`, is bundled with the plugin and runs on your own machine. Its documentation is in `servers/fhir/README.md`.

**4. Check the FHIR scope when you log in.** The FHIR connector ships read-only by default. Its write tools require an explicit opt-in scope at login, and the plugin's README warns against pointing them at a production electronic health record (EHR) system.